AI Fluency for Scientists (beta), a Claude Academy course, has learners build three things. One is a workspace where Claude already knows their research, so they can stop explaining it. Another is an agent that finds the new papers in their field and reports to them every week. The last is a five-task benchmark that shows whether a new model is better at their work.